Kofi has thirty minutes on Thursday with the vice president who owns the budget for his company's Claude Enterprise deployment. His draft slides are full of usage charts, yet he cannot say what he wants her to approve.

To agree on spend governance, an administrator should bring the budget owner three items. The first is the proposed defaults: the organization-wide default model, plus the default model and effort cap (a limit on effort level) for any custom role that needs different ones. The second is the review cadence and who runs it, for example a monthly pass over the analytics dashboard with a named owner. The third is the rule to apply before approving any cap increase, such as confirming that the extra spend is justified and not a symptom of a costly setting. Kofi cuts his deck to those three proposals and asks for a decision on each.